**My parser crashed because a Managed Agents thread's `agent` had no `id`. Every agent has an ID and version, doesn't it?**

Inline agents don't. When a session thread's `agent` has `type: "inline"` in the Claude API's beta Managed Agents sessions, no Agent resource stands behind it, so it has neither `id` nor `version`. Such an agent is defined inline, either in a workflow run's plan or when a session thread is spawned, and it is not saved.

For a label, use `name`, which is the name the agent's definition gave or one that the server assigned. Its `execution_identity` is the session's execution principal. It also carries `description`, `model`, `system`, `tools`, `skills` and `mcp_servers`. Check `agent.type` before reading `id`.